An agent configuration in Claude Managed Agents is a reusable, versioned definition of what a session runs. It bundles five things: the model, the system prompt, the tools, the MCP servers and the skills. Because the configuration is reusable, more than one session can run the same setup. The Console agent builder is the related visual interface in the Claude Console, where a developer can create, configure and test agents.